**Briefing: organization-wide effort lock in Claude Code (Dec 8, 2026)**

On Dec 8, 2026, Anthropic's Claude changelog carried an entry titled "Admins can now lock effort level in Claude Code." It is filed under the department "IT and admins."

**What changed.** An admin can now pick one effort level and lock it for the whole organization in Claude Code. In the changelog's words, the result is that "everyone works at the level they choose," where "they" refers to the admins. The lock holds a single level, and its scope is everyone in the organization.

**Where it is configured.** The lock is applied through managed settings, which is where the admin records the chosen level. The setting that does this is named `lockedEffortLevel`, and its value is the level that everyone should use. Anthropic illustrated the announcement with a `managed-settings.json` code card in which `lockedEffortLevel` is set to `high`. That value is an example, since the choice of level belongs to the admin.

**Version condition.** Anthropic states that the lock works in Claude Code 2.1.340 and later, which makes 2.1.340 the earliest version for which the feature is described as working.